**Is it the port number or the word "localhost" that Claude Sonnet 5.6 dislikes?**

*My teammate's MCP connector setup calls the server `localhost:8080`, and the request fails with a 400. I guessed that local addresses are blocked as names.*

The colon is the cause. With the MCP connector, Claude Sonnet 5.6 rejects `localhost:8080` as a server name because of that character. A short name that uses only ASCII letters, digits, hyphens, and underscores needs no change, so something like `dev_server-8080` fits the safe pattern. Names outside that pattern aren't all known to fail. Send a test request with each one, and rename the server if the API turns it down. Acceptance on Claude Sonnet 5.5 proves nothing here, since Claude Sonnet 5.6 refuses some names that the older model allows.